# One budget, many threads: what happens at the spending cap

A multiagent session in Claude Managed Agents (beta, header `managed-agents-2026-04-01`) runs each agent in a separate session thread, yet the session budget is not divided among them. It is a single cap that all threads draw on. The amount is expressed in cents, so "500" means $5.

Two rules govern the cap. The cost of each thread is priced at the model that served that thread, so threads served by different models are each priced at their own model. And as the cap is reached, threads pause independently, so you should not assume that they all stop at the same moment.

Independent pausing makes per-thread status worth checking near the cap. The thread list accepts a `statuses[]` query parameter that limits the result to the statuses you name, and you repeat it to name several:

```
?statuses[]=running
?statuses[]=running&statuses[]=idle
```

The first form shows which threads are still working. The second adds those that are idle. Omitting the parameter returns threads in every status.

Suppose a cleanup script then sends a `user.interrupt` event to each child thread by its `session_thread_id`. The outcome depends on the thread's state:

- A child thread that is idle with the stop reason `budget_reached` is unaffected, because the interrupt is a no-op. The same holds for one that is idle with `end_turn`.
- A terminated thread makes the request fail with a 400 error.

The script can skip the first group, and it must either leave out terminated threads or handle the 400.